`IZoomVideoSDKShareHelper` is the screen sharing interface of the Zoom Video SDK for Windows. `startShareScreen(monitorId)` shares a monitor, `startShareWindow(hwnd)` shares a window identified by its handle, and `stopShare()` stops sharing. `lockShare(lock)` locks sharing. Two query methods return a `bool`: `isShareLocked()` tells whether sharing is locked, and `isOtherSharing()` tells whether someone else is sharing. These descriptions follow the Windows API reference in the Zoom plugin of Anthropic's knowledge-work-plugins repository.

```cpp
IZoomVideoSDKShareHelper* share = sdk->getShareHelper();
share->startShareScreen(monitorId);
share->stopShare();
share->startShareWindow(hwnd);
```